Four hiring decisions call for specific advice from Claude in the chief of staff agent example of Anthropic's claude-cookbooks repository: the mix of senior versus junior hires, a remote versus in-office strategy, compensation packages, and interview process optimizations. The request is introduced by the line "Provide specific recommendations on:" and comes after a list of talent market items to analyze and report on. It is the closing part of the `talent-scan` command, whose file is `claude_agent_sdk/chief_of_staff_agent/.claude/commands/talent-scan.md`.